**Using your own tools when you message Claude Tag**

When you send Claude Tag (Claude working in your team's Slack workspace) a one-to-one direct message, the tools of yours that apply are the ones on your own claude.ai account. In a Slack channel or a group DM, those same tools come into play only for tasks you asked for, and not until you give permission. The setting behind this behavior is your list of personal connectors on claude.ai, which you change yourself.